**CarGurus app in Claude: what is it supposed to help with once I have several cars in mind?**

Its Claude marketplace listing names two situations: comparing options and narrowing down to a shortlist. In both, the listing says the CarGurus app "helps you translate real-world needs into confident car-buying decisions." That wording is the listing's own claim about the app's purpose. A real-world need here is something like wanting "reliable commuter vehicles," one of the sample searches that the listing quotes. You state the need in plain language, the app searches vehicle listings for it, and you can then review the matches using their photos, specifications, safety information and dealer details.